"Assume breach" is a Zero Trust principle that tells designers to build systems while expecting that compromise will occur. Anthropic's guide on Zero Trust for AI agents explains that the aim is to limit the damage an attacker can cause, rather than to focus on preventing intrusion. In practice, the principle calls for three things: segmenting by identity, implementing fine-grained access controls, and ensuring that compromising one system doesn't grant access to others.